Nadia teaches an evening programming course and wants a pared-down Claude Code for beginners: fewer modes to stumble into, nothing working in the background, no built-in extras to explain, and no link handler registered on the classroom computers.

Four Claude Code settings each remove one piece:

- `disableAutoMode` removes auto mode from the permission mode cycle.
- `disableAgentView` turns off background agents and agent view.
- `disableBundledSkills` turns off bundled skills and bundled workflows.
- `disableDeepLinkRegistration` stops Claude Code from registering the `claude-cli://` handler.

Two of these do more than their names suggest: `disableAgentView` also covers background agents, and `disableBundledSkills` also covers bundled workflows.

All four can go in any settings file, so Nadia needs no organization-deployed managed settings. The course repository's `.claude/settings.json`, a local `.claude/settings.local.json`, or the user file `~/.claude/settings.json` on each machine will accept them.